**Cleaning up request headers when moving to Claude Sonnet 5.6**

On Claude Sonnet 5.6, adaptive thinking happens between tool calls without any opt-in, so the beta header `interleaved-thinking-2025-05-14` can go. An application leaving Claude Haiku 4.5, Claude Sonnet 4.5, or Claude Sonnet 4 should delete it along with `context-1m-2025-08-07`, which the new model also has no need for. When the starting model is Claude Sonnet 4, the cleanup of Messages API code extends to another pair of beta headers, `token-efficient-tools-2025-02-19` and `output-128k-2025-02-19`.